Olumide's research assistant reads web pages on request, and he wants a table showing each address, how the server answered, how big the response was and how long it took. He was about to repeat every request himself to collect those numbers.

The `WebFetch` tool in the TypeScript Agent SDK returns them with the page. In `WebFetchOutput`, the fetched content is in `result`, and the HTTP status and metadata are in `code`, `codeText`, `bytes`, `durationMs` and `url`. The optional `artifactRead` object is Claude Code's own record, present only when Claude fetched an artifact the session can publish to, and his table can leave it out.

```typescript
type WebFetchOutput = {
  bytes: number;
  code: number;
  codeText: string;
  result: string;
  durationMs: number;
  url: string;
  artifactRead?: {
    slug: string;
    ver?: string;
    seeded?: false;
  };
};
```